Enrichr MCP Server is a plugin in the Claude marketplace, made by Tianqi Tang. It is a Model Context Protocol (MCP) server that provides gene set enrichment analysis, and it does so using the Enrichr API. The one-line summary on its marketplace listing reads "Gene set enrichment analysis using Enrichr API with multi-library support".